An e-learning authoring tool lets course creators choose which Claude model powers their agent. The developer wants the dropdown to offer only choices that work with the "your agent is waiting" notifications.

Those notifications are Claude Managed Agents webhooks, a beta feature (header `managed-agents-2026-04-01`) on the Claude API and Claude Platform on AWS. Twenty models are supported, and these exact IDs can populate the menu:

- Fable: `claude-fable-5-2`, `claude-fable-5-1`, `claude-fable-5`
- Mythos: `claude-mythos-5-2`, `claude-mythos-5-1`, `claude-mythos-5`, `claude-mythos-preview`
- Opus: `claude-opus-5-6`, `claude-opus-5-5`, `claude-opus-5`, `claude-opus-4-8`, `claude-opus-4-7`, `claude-opus-4-6`, `claude-opus-4-5-20251101`
- Sonnet: `claude-sonnet-5-6`, `claude-sonnet-5-5`, `claude-sonnet-5`, `claude-sonnet-4-6`
- Haiku: `claude-haiku-5-5`, `claude-haiku-4-5-20251001`

Two IDs carry a date suffix, `claude-opus-4-5-20251101` and `claude-haiku-4-5-20251001`, and should be copied in full.